**Request fidelity in the Anthropic C# SDK**

The contributor guide (CLAUDE.md) of the anthropics/anthropic-sdk-csharp repository, home of the official C#/.NET SDK for the Claude API, lists several mistakes that change what a caller actually sends.

The first is rewriting a request to make it "work". Contributors are told not to hoist, merge, reorder or drop any part of a request the caller built. Inputs are mapped as they are, and the API is left to reject what it does not support. The caller then receives an actionable 400 error, which is preferred to silently different semantics. Protocol translation in the platform adaptation handlers, such as moving `model` into the URL or `anthropic_version` and `anthropic_beta` into the body, is classed as mapping and remains allowed.

A related mistake is guessing what a model can do from its ID. Lists and prefixes of model names go stale at the next launch, and they do not match Bedrock, Vertex or Foundry spellings or custom deployment names. The guide's alternatives are an explicit option or simply sending the request. Two exact-match tables mirrored verbatim from the other SDKs are accepted precedents: the thinking-enabled deprecation warning and the non-streaming token limits.

Data can also be lost by accident. The SDK's models are backed by raw JSON (`RawData`, `FromRawUnchecked`), so API output relayed into a new request should carry that raw data across. Rebuilding from typed properties drops fields such as `caller`.

Finally, a request can gain something unintended. Request models are immutable, built once and extended with `with`. The pattern `Prop = cond ? value : null` does no harm on most optional properties, which ignore the `null`. On properties the OpenAPI spec marks nullable, including `ContextManagement`, `CacheControl` and `Container`, it goes out as `"prop": null`, and the API may treat that differently from an omitted property.